At a veterinary clinic, an agent drafts a spreadsheet of vaccination reminders each Monday. The developer's first version asks it to paste the rows into its reply, and a script then copies them out of the text.

Claude Managed Agents (beta) has a direct route from the agent back to the host application. Anything the agent writes to `/mnt/session/outputs/` during a session is captured automatically by the Files API, the platform's interface for uploading, listing and downloading files. The application lists and downloads those files afterwards. The developer tells the agent to save `/mnt/session/outputs/reminders.csv`, enables its `write` or `bash` tool, and fetches the file once the turn completes.

The directory exists in Anthropic's cloud containers. A self-hosted sandbox, where tools execute in the developer's own infrastructure, has no `/mnt/session/outputs/`.